"Will it still know which scales a student practiced last week?" asks the founder of a music-practice coach. "And can it call our metronome function?" The agent is built on Claude Managed Agents (beta), and the plan is to host its sandboxes with the `cma-sandboxes` Helm chart, which starts one Kubernetes pod per session.

The two questions get different answers. Every sandbox pod in the chart runs the `ant` CLI worker. These pods support Managed Agents memory stores, using the default sync settings, so a memory store can be part of the design. Custom tools are not supported in the pods, which means the metronome function can't be offered as a custom tool on this chart.

The sandbox-per-session pattern has two other setups to evaluate: a spawn script called by the `ant` CLI, and an SDK poller.